An interactive spreadsheet is one format in which Anthropic teaches prompt engineering for Claude. It suits a person who learns by doing and would like a lighter-weight version of the prompt engineering tutorial. Of the two interactive tutorials that Anthropic offers as a starting point, one on GitHub and one in spreadsheet form, the option matching this description is the Google Sheets prompting tutorial.